The `SendMessage` tool in Claude Code isn't limited to the main conversation: a subagent that has it can resume another agent. In an interactive terminal session, the resumed agent reports back to the subagent that resumed it, and that subagent waits for the result before finishing its own work. There is an exception when a subagent messages an agent it reports to, such as its own launcher. Claude Code then resumes that agent without redirecting its results.